Two exports of the same October disagree at a grocery cooperative. The developer pulled Claude cost per store project in early November and again in December, overwrote the first file, and now can't tell which store's number moved.

That movement is possible by design. In Usage and Cost Analytics API reports grouped by claude.ai project or project tag (a key and value label on a project, such as `cost_code`), a past month's total for a project or tag value can change. It can change even when the month's rows added up to the overall total, and no fixed date marks it as final. The developer should save each month's report as its own copy, request that month again later, and compare the rows to see which ones changed. These reports are in beta and available only to Claude Enterprise organizations with access to project tags.